Lucía, a clinic scheduler, linked her company Microsoft account to Claude. It finds any email she asks about, yet it can't move a meeting for her. A friend at another company says that Claude reschedules his meetings without trouble.

The difference is an admin setting. For work or school accounts, Claude's Microsoft 365 connector is read-only unless an admin has enabled write tools, which are the tools that take actions such as sending email, updating the calendar, creating files or sending Teams messages. Claude can always search and analyze Lucía's data, and her admin decides whether it can also act. If write tools are turned on, Claude still works within her existing Microsoft 365 permissions. With or without write tools, Claude can't change Teams settings or permissions.